Strict data governance requirements apply in industries where Semgrep frequently has customers. "Security and privacy are non-negotiable for us and our customers," co-founder Drew Dennison said in Anthropic's case study, adding that a secure, compliant setup gives Semgrep flexibility with no compromise on performance. The setup he meant is one where Claude can be accessed inside private environments, an organization's Amazon Virtual Private Cloud (VPC) for example, and the service that provides it is Amazon Bedrock.